To send Claude just the latest turn and let the API supply the earlier ones, point the request at the last response's `id` and drop both `system` and `tools`; including either is a 400 error. In Python, with `previous_id` holding that `id` and `new_messages` holding only the fresh messages:

```python
client.beta.messages.create(
    model="claude-opus-5-6",
    max_tokens=16000,
    cache_control={"type": "ephemeral"},
    messages=new_messages,
    thread={"type": "continue", "previous_message_id": previous_id},
    betas=["message-threads-2026-08-12"],
)
```

The `"continue"` type marks this as the continue request of a message thread, a beta feature of the Messages API.